**A Rust handler that has started a build but has no output yet**

After kicking off a build that takes minutes, a Rust tool handler needs to reply to Claude immediately without claiming success or failure. The Messages API's async tools feature handles this through a result marked as running. Such a block must be free of `is_error`, because the API doesn't allow that flag next to `status`. This rules out `error_result()`, which sets the flag. In the Claude Rust SDK, chain the status onto an ordinary result:

```rust
call.result("Started the build. It is still running.").status(ToolResultBlockParamStatus::Running)
```